**We already meet the Red Team Access controls for Claude's Cyber Verification Program. What more does Specialized Access require?**

Two additions: single sign-on, and managed devices with malware protection. Specialized Access, the Cyber Verification Program (CVP) tier for red teaming systemically important infrastructure, keeps every Red Team Access control, so your organization attests to this full set:

- phishing-resistant multi-factor authentication (MFA)
- API keys replaced at least every seven days
- company-domain accounts
- organization-controlled devices
- outbound network controls
- background checks
- single sign-on
- managed devices with malware protection

Beyond the controls, you must show authorization to test such systems and detail what you can't accomplish in Red Team Access.